**How long a security sign-off stays stored**

A team that runs a recipe-sharing app set a calendar reminder to re-enter its security sign-offs in claude.ai every few months. The developer who set it assumed that old entries get purged after a while.

These sign-offs are attestations on the Security posture page in claude.ai. Each one has fields (such as the control, the value, and who attested) and a comment (the written answer saved with it). Anthropic stores both parts until someone clears the attestation or Anthropic deletes them along with the organization.

The reminder is therefore unnecessary as a guard against purging. To remove an attestation, someone clears it. Re-entering has its own effect: attesting again, unless the save is refused, replaces the fields, and the comment is kept, replaced, or deleted.